Kwame manages laptops for an agency that uses Claude for Government. His analysts are set up with long-running tasks on and quick conversations off, and he plans to keep that layout by pushing a value through the device management tool.

Two things affect his plan. From November 10, 2026, members whose settings give them Cowork, the feature for longer tasks that Claude works through on its own, get the **Standard** home in Claude Desktop 4.29.0 or later. **Standard** combines Chat and Cowork, so turning off **Chat in Claude Desktop** or **Advanced file analysis in Chat** has no effect for those members.

The device profile is also the wrong place for the change. To change the home, a tenant administrator or organization owner uses the **Claude Desktop home** setting on the **Config** page in the admin portal, not `desktopHome` in a device management profile.